Bloomberg Law is a plugin in the Claude marketplace on claude.com. Its listing carries the tagline "Legal intelligence powered by Bloomberg AI" and offers an "Add to Claude" button. The plugin connects Claude to Bloomberg Law MCP, and through that connection Claude can reach a collection of federal and state court dockets.